**`auto_approval` and `decision` resolutions**

`auto_approval` and `decision` are the two kinds of resolution for a spend limit increase request in the Claude API's beta organization resource. A request has the `auto_approval` resolution when it was approved automatically under the organization's auto-approval setting. Every other resolution is a `decision`. That category covers an approve or deny call to the Spend Limit Increase Requests API, an admin's action in claude.ai, and an action by Anthropic.